On marathon morning, families paste the race's live results link into a spectator app and hear that their runner is still at the halfway mark. The Claude API's web fetch tool caches results to improve performance and cut redundant requests, so what it returns may lag behind the page. The caching is managed automatically and may change over time. For a page updating this quickly, the developer sets `use_cache`, which defaults to `true`, to `false`:

```json
{
  "tools": [
    { "type": "web_fetch_20260318", "name": "web_fetch", "use_cache": false }
  ]
}
```

Bypassing the cache increases latency, so it suits rapidly changing pages or an explicit user request for fresh content, and the course description can stay cached. The parameter requires `web_fetch_20260309` or later. Microsoft Foundry deployments hosted on Azure support only `web_fetch_20250910` and have no cache bypass.